**Aren't MCP tunnels and self-hosted sandboxes in Claude Managed Agents just two names for the same feature?**

They are separate features that control different things. MCP tunnels let you connect Claude to Model Context Protocol (MCP) servers that run inside your private network, so they govern how Anthropic reaches those servers. Self-hosted sandboxes govern where the agent's code executes, and they are meant for teams that want control over tool execution.

A team whose MCP server runs on a private network would use an MCP tunnel to let Claude reach it. A team that wants the agent's code to run in its own environment would use a self-hosted sandbox. Anthropic says the two give you the ability to control exactly what stays inside your boundary.